**Q: I juggle several Claude Code sessions with different settings and lose track. Can the status line tell me whether fast mode or thinking is on, which vim mode I'm in, and which agent is running?**

All four are in the JSON session data that Claude Code hands to your status line script on stdin:

- `fast_mode`: whether fast mode is enabled for the session
- `thinking.enabled`: whether extended thinking is enabled for the session
- `vim.mode`: the current vim mode, one of `NORMAL`, `INSERT`, `VISUAL` or `VISUAL LINE`, when vim mode is enabled
- `agent.name`: the agent name, when you run with the `--agent` flag or have agent settings configured

The last two depend on those conditions, so write the script to cope with sessions that have vim mode off or no agent configured.